Couples using a wedding-planning app ask it to shortlist venues, then wait on screen. Behind the spinner, `claude-sonnet-5-6` checks availability, prices and reviews over many tool calls. The developer's fix for long waits is a timer that kills the loop, which sometimes leaves the couple with nothing to read.

This workload matches what task budgets (beta, header `task-budgets-2026-03-13`) do best: agentic workflows in which Claude makes multiple tool calls and decisions before it finalizes output and awaits the next human response. They suit three needs: self-regulated token spend on long-horizon tasks, a predictable per-task cost or latency ceiling, and a graceful finish. With a `task_budget` in `output_config`, `claude-sonnet-5-6` receives a token countdown and can summarize the venues it found or report its progress as the budget nears, rather than being cut off mid-action. The budget is advisory.